**Questions and answers on Canopy's interface conventions**

Canopy is a JIRA-like project management application whose build plan appears in Anthropic's riv2025-long-horizon-coding-agent-demo repository, which is archived and unmaintained.

**What look is the plan trying to avoid?**
It names "AI-generated purple gradients, excessive rounded corners everywhere" and a generic "modern" aesthetic. Its alternative pairs deep greens, warm earth tones and amber accents (the forest canopy palette) with subtle organic touches. The layout borrows JIRA's information density but adds better whitespace, aiming for something distinctive and professional.

**How is that whitespace measured?**
The base unit is 4px, and standard spacing comes in 8px, 12px, 16px, 24px and 32px. Card padding is 16px and the page margin is 24px.

**How rounded are the corners?**
Three border radii are defined: small at 4px, medium at 8px for cards and dropdowns, and large at 12px for modals.

**Which fonts does Canopy use?**
Headers are set in Space Grotesk and body text in DM Sans. Monospace text uses JetBrains Mono, with SF Mono as its fallback. A page title is 24px at weight 600, whereas body text is 14px at weight 400. Line heights are 1.2 for headers, 1.5 for body and 1.7 for long text.

**What buttons exist?**
Five styles are listed: primary, secondary, ghost, danger and disabled. Small buttons are 32px tall, default ones 36px and large ones 40px.

**Where is the save button?**
The data persistence design has none. Mutations fire API calls, so saving happens automatically. Data is stored in DynamoDB via a Lambda API, while React Query provides caching, optimistic updates and background refetching.